**How does the Humantic AI plugin for Claude get a seller ready for a sales meeting?**

Preparation of this kind belongs to the `meeting-prep` skill. According to the Claude marketplace listing for the Humantic AI plugin, made by Humantic AI, Inc., the skill prepares a seller for a specific sales meeting and builds that preparation around the one outcome the meeting has to produce. The topics it covers include who is in the room, how each person takes information, what changed at the account, and the ask that the seller will make.